Before spending time on it, an in-house counsel wants to know what she would get back from handing Claude her NDA playbook, template and unacceptable terms list to prepare a Claude Project for reviews.

The Claude Academy NDA review example shows the result. Claude produced two files. The first was an NDA Review Standards Guide, a 7-page Word document for Project knowledge. It covered voice and tone principles, a three-part comment structure with sample markup, severity indicator definitions, a standard terms reference, unacceptable terms tables organized by Critical and High risk, scope expansion flags, escalation triggers and a quality standards checklist.

The second was a Markdown file of project instructions, ready to paste into the Project's custom instructions field so that Claude applies the guide in each review.